Why did a cost label vanish from a chat overnight? A developer maintaining an internal budgeting app for a film production company sees a claude.ai chat whose labels were populated yesterday and are empty today. Her code also has a branch for a null value that never runs.

The Claude Compliance API, available to Claude Enterprise organizations, never returns `null` for a chat's `tags` field. An empty object, `{}`, appears when the chat has no tags, and also in cases such as these: the chat is in a project, the chat is deleted (`deleted_at` is set), or the organization isn't eligible for tags.

Here a producer had moved the chat into a project. The `tags` field never holds the project's tags, so it went empty. If the chat leaves the project, its own tags appear in `tags` again. She can delete the null branch and check for project membership and deletion instead.